The internal reporting script at a game studio shows exactly 20 rows of Claude Code activity per day, although far more engineers use the tool. The script sends only a date.

Twenty is the default page size of the Claude Code Analytics API, an Admin API endpoint on the Claude API. Two optional parameters control what comes back. `limit` is an integer for records per page; it defaults to 20 and can go up to 1000. `page` is a string that takes the opaque cursor token returned in the previous response's `next_page` field. The studio can raise `limit` to fetch more at once and still use `page` whenever more records remain.

```bash
curl "https://api.anthropic.com/v1/organizations/usage_report/claude_code?\
starting_at=2025-09-08&\
limit=1000" \
  -H "anthropic-version: 2026-10-21" \
  -H "x-api-key: $ANTHROPIC_ADMIN_KEY"
```

A follow-up request adds `page=` with the `next_page` value copied unchanged.